**Build subagents yourself, or use existing support?**

A developer who wants to hand independent pieces of a task to helper agents should first check which Claude product the application runs on. Code that calls the Messages API directly creates each helper as an additional request holding only the context chosen for it. Projects built on Claude Managed Agents or on the Agent SDK have another route, because both provide subagent support of their own.